Ingrid is a day away from releasing a Claude Code plugin for her accounting firm's staff. It connects to an outside service, and she has never checked what happens when that service is unreachable.

The mcp-integration skill in the plugin-dev plugin (anthropics/claude-plugins-official) advises testing a Model Context Protocol (MCP) integration before publishing, and handling connection and tool errors gracefully rather than skipping error handling. It names two testing tools. The `/mcp` command shows all servers, including those a plugin provides. Debug logging shows connection attempts, tool discovery, authentication flows and tool call errors:

```bash
claude --debug
```

For connection failures, the skill suggests fallback behavior in commands and informing the user of the problem. For failed tool calls, it suggests validating inputs beforehand, giving clear error messages, and checking rate limiting and quotas.